**Pull request: stop forcing the inventory lookup now that we run Claude Fable 5.1**

**Why.** Our stock assistant sent the Claude API `tool_choice` `{"type": "any"}` with `strict: true` on its tool. That request ran on Claude Fable 5. After the upgrade to Claude Fable 5.1, it fails with a 400:

```
tool_choice: type "tool" and "any" are not supported for this model.
```

Forced tool use (`any`, or `tool` with a name) is supported model by model. Claude Opus 5 accepts it and Claude Opus 5.5 does not. Switching to another recent model would not help, because Fable 5.2, Mythos 5.1 and 5.2, Opus 5.6, and Sonnet 5.5 and 5.6 reject it as well.

**What changed.**

1. `tool_choice` is now `{"type": "auto"}`.
2. The prompt gained the line "Use the search_database tool to answer."
3. A new check retries the request when the response has no `tool_use` block, since `auto` lets Claude answer without a call.
4. `strict: true` stays on the tool. Combining it with `any` applies only to models that accept forcing, but with `auto` it still keeps the arguments schema-valid when `stop_reason` is `tool_use`.

```json
{
  "tools": [{
    "name": "search_database",
    "description": "Call this when the user asks about stock levels",
    "strict": true,
    "input_schema": {
      "type": "object",
      "properties": {
        "sku": {"type": "string", "description": "Product code"}
      },
      "required": ["sku"]
    }
  }],
  "tool_choice": {"type": "auto"}
}
```

**Also touched.** The pre-flight `count_tokens` call and the nightly Batches job each built their own `tool_choice`. Both return the same 400 for `any` or `tool` on these models, so both now send `auto`.